A solo employment lawyer returns from two weeks away and can't remember which client files are open or which one she left selected. The employment-legal plugin in Anthropic's claude-for-legal GitHub repository has a command for this. A matter workspace is a folder that keeps one client engagement's context apart from every other, and this subcommand surveys them all:

```
/employment-legal:matter-workspace list
```

The skill tells Claude to enumerate `matters/*/matter.md`, read each file's front-matter or first few lines to get its status, and print a table with six columns: Slug, Client, Matter type, Status, Opened and Active. The currently active matter carries a `*`. If anything exists under `_archived/*`, those closed matters appear under their own "Archived" heading. Workspaces are off by default and turn on at cold-start for private-practice users or by editing `## Matter workspaces` in the practice-level CLAUDE.md.